A consultant in Portland is confirming a call with two clients and wants the invitation to be impossible to misread. Her calendar, though, stores its events one way and labels them another.

Two rules in the chain-seams guide of Anthropic's Small Business plugin cover this. First, whenever something is outward-facing or a meeting has attendees, Claude is to convert the time into the owner's zone and print the zone, as in "9:00am PT." Second, when the time-zone signals disagree, Claude is to say so rather than pick one quietly. The guide offers this wording: "Your calendar stores these as Eastern but is labelled Pacific — I've read them as 8:00am Portland time. Worth a look."

The guide weighs the costs plainly: a named contradiction takes ten seconds to check, while a silent guess costs a meeting.